# Oral exam transcript: which Claude API tool features needed a beta header?

A beta header is a request header that switches on a Claude API beta feature. The examiner in this fictional transcript asks about releases from February to June 2025.

**Examiner:** Name the tool versions that Anthropic released on February 24, 2025.

**Candidate:** There were three: `bash_20250124`, `text_editor_20250124` and `computer_20250124`. The computer use tool required `computer-use-2025-01-24`. The bash tool and the text editor tool worked with no beta header.

**Examiner:** Did the bash and text editor tools gain new abilities that day?

**Candidate:** No. Each did what its previous version did. The update decoupled them from the computer use system prompt, which made them independent of computer use.

**Examiner:** And the computer use tool?

**Candidate:** It gained command options, including `hold_key`, `left_mouse_down`, `left_mouse_up`, `scroll`, `triple_click` and `wait`.

**Examiner:** Two later betas concerned what happens around a tool call. Describe them.

**Candidate:** Interleaved thinking launched on May 22, 2025 and enabled Claude to think in between tool calls. Its header was `interleaved-thinking-2025-05-14`. Fine-grained tool streaming launched on June 11, 2025 and enabled Claude to stream tool use parameters with no buffering and no JSON validation. Its header was `fine-grained-tool-streaming-2025-05-14`.

**Examiner:** Both of those values end in `2025-05-14`. Does one header cover both features?

**Candidate:** Each beta had its own header value. The date inside the value also differs from both launch dates.